**Q: I assumed each worker should see only its own subtask, to keep it focused. Does it need the original request too?**

In the orchestrator-workers pattern from the Claude Cookbook (December 19, 2024), workers get more than their subtask. During the execution phase each worker LLM receives the original task, the type and description of the subtask that the orchestrator LLM assigned to it, and any additional context provided. Supplying both the original task and the specific instructions is a deliberate design decision that gives workers better context. The recipe's Python `FlexibleOrchestrator` class fills the worker prompt template like this, where `task_info` is one parsed subtask:

```python
worker_input = self._format_prompt(
    self.worker_prompt,
    original_task=task,
    task_type=task_info["type"],
    task_description=task_info["description"],
    **context,
)
```